A game studio has three carefully tuned helper agents for localization: a translator, a glossary builder and a file formatter. The studio wants its lead agent to use those three and never make up helpers of its own.

The lead is a coordinator on the `multiagent_20261001` type in Claude Managed Agents (beta), and the three helpers are its roster. By default `subagents` is enabled along with its `inline_agents`, which lets the coordinator delegate to agents it defines itself. To keep the roster and stop that, the studio sets `subagents.inline_agents` to `{"type": "disabled"}`.

The level matters. Setting `subagents: {"type": "disabled"}` turns the roster off as well, so the three helpers would be lost too.

If dynamic workflows (the `workflows` setting, for many-piece runs) are on, the studio also disables `inline_agents` under `workflows` and lists the workers in `workflows.predefined_agents`.